**The GitHub token of a mounted repository**

The GitHub token supplied for a repository mounted in a Claude Managed Agents (beta) session is usable by code in the sandbox. With it, that code can fetch from the mounted repository and push to it for the whole session. Use a fine-grained token that carries the minimum permissions, and grant write access only if the agent must push.